**Q: How do I make Claude Sonnet 4.6 reason more or less? Is there a setting for how many tokens it gets to think with?**

The control to use is the effort parameter. Claude Sonnet 4.6 supports adaptive thinking, a mode in which the model itself decides how much thinking a request needs, and effort steers that decision. On the Claude API, effort defaults to `high` for this model when you don't set it.

The token-count setting you have in mind is `budget_tokens`. It belongs to extended thinking, the manual mode used on earlier models, where the developer sets the thinking budget by hand. Extended thinking is deprecated on Claude Sonnet 4.6, so write new code around adaptive thinking and effort.